**When a profile's download value is lost**

A profile can say `none` for downloads from SSH hosts and WSL Code sessions, and Claude Desktop (5.1231.0 or later) can still treat the setting as unset. This happens when the profile also carries a key that isn't an app-behavior key, for example an inference provider or bootstrap key, and the bootstrap server or Enterprise Admin Console omits the setting. The omission overrides the profile. The fix is to repeat the identical value in the console or in the bootstrap response, where the key, `remoteFileDownloads`, goes inside the `codeSurface` object.